A 1512x982 capture is narrower than 1,568 pixels, but it holds about 1.48 million pixels, more than a budget of approximately 1.15 megapixels allows. A 1280x800 capture, at 1,024,000 pixels, satisfies both the long-edge maximum and the total. An application that sends computer use screenshots through the Claude API checks against this pair of numbers when the model is earlier than Claude Opus 4.7. From Claude Opus 4.7 onward, the ceilings are 2,576 pixels on the long edge and 4,784 visual tokens.